**Nobody knows who owns that server**

An IT administrator, Kofi, gets word of a vulnerable library. His first question is which machines run it, and his second is whom to call. The spreadsheet he inherited is two years old and lists no owners.

This gap is the subject of the "know what you have" part of Anthropic's workshop "Cyber at the Frontier, Level 1: Defend at the Speed of AI." Participants build a systems inventory with Claude, meaning a list of the systems they operate. The inventory records what each system runs and who owns it, which are the two answers Kofi was missing. Anthropic says the time from a public patch to a working attack has fallen from weeks to hours, so there is little time to hunt for owners later. Attendees leave the 90-minute session with the inventory started, not finished.